Organization settings > Members, on Claude Team and Enterprise plans, shows who holds each role: Primary Owner, Owner, Admin or User. Owners are the people who can change the organization settings that enforce an AI use policy. Anthropic's guidance for nonprofits is to keep Owners to one or two named people and to make one of them the policy owner, the person named in the organization's AI use policy as responsible for it. The Enterprise plan can also add custom roles.